Two bioinformaticians share an office and an unreliable network. Amara's remote link to her Claude Code session dies after a single hiccup and claims her login expired. Her colleague's link rides it out. Amara is on a build older than v2.1.238, and he is on a newer one.

Before v2.1.238, Claude Code stopped Remote Control with `Claude.ai login expired — run /login to restore Remote Control` as soon as one login refresh got no answer. From that version on, it keeps Remote Control running and retries while the connection's current credential is still valid.

Sign-outs were also labeled differently. The cases that now say `Signed out of Claude`, such as running `/logout` in another terminal, were reported before v2.1.238 as `JWT refresh failed: no OAuth token — run /login`. On Amara's build, either message calls for `/login`.